Jonas is writing a pre-release check for his Model Context Protocol (MCP) server's instruction bundles. His first draft applies one strict pattern to every part of every address, and it rejects folder names that a partner team insists are fine.

SEP-2640, the MCP Skills Extension (created 2026-04-23, status Final), treats the parts differently. A skill is a directory with a `SKILL.md`, addressed as `skill://<skill-path>/<file-path>`. Within `<skill-path>`:

- The final segment is the skill's `name` and MUST satisfy the Agent Skills specification's naming rules.
- The first segment occupies the URI authority component and SHOULD be a valid `reg-name` per RFC 3986.
- Any other prefix segments SHOULD be valid URI path segments.

No further constraints are imposed on the prefix segments. For `acme/billing/refunds`, Jonas applies the naming rules to `refunds`, the `reg-name` check to `acme`, and the path-segment check to `billing`.